**Applicant and transaction lookup tools in Sumsub for Claude**

The Sumsub integration for Claude includes six applicant lookup tools and two transaction tools, according to its Claude marketplace listing. The applicant lookups are `applicant_list`, `applicant_get`, `applicant_status_get`, `applicant_timeline_get`, `applicant_aml_case_get` and `applicant_fraud_network_list`, where AML stands for anti-money laundering. For transactions, the integration offers `transaction_get` and `transaction_list`. All eight belong to the integration's set of 18 tools.